**Q: My logs for an SDK MCP server show the JSON-RPC `id` as a string on one version of the TypeScript Agent SDK and as a number on the next. Which is it?**

Both logs can be correct, because the type changed twice. Version 0.3.326 of the Claude Agent SDK for TypeScript changed the JSON-RPC `id` of requests to an SDK MCP server from a number to a string. Version 0.3.327 changed it back to a number.

The 0.3.327 release also undid a fix. Version 0.3.326 had fixed a problem in which a tool result from an SDK MCP server was lost, or delivered to another call, after a reconnect. Version 0.3.327 reverted that fix, so an app on 0.3.327 should not count on it.